A teaching fellow opens a student's new eviction memo and sees that the last two parts hold prompts instead of reasoning. She asks whether the tool stopped early.

The gaps are deliberate. In the `memo` skill of Anthropic's legal-clinic plugin (anthropics/claude-for-legal), the Application is a `[STUDENT ANALYSIS: ...]` block. The skill's instruction is: "List the facts that matter. Let the student do the applying." Its example lists a heater broken since November, when and how the client notified the landlord, the landlord's response, and state-specific questions such as whether written notice or rent escrow is a procedural prerequisite.

The Conclusion is explicitly blank:

```
[STUDENT CONCLUSION: Based on your research and analysis above, what's the
likely outcome? How strong is this defense? What are the weaknesses?]
```

The student answers those questions after doing the research and analysis.